**Auditing fresh identity tokens issued for Claude Code sessions**

The Claude Code agent proxy issues short-lived identity tokens for anthropic_oidc credentials and keeps them briefly in a token cache. Only a fresh issuance is logged as a mint; requests answered from that cache leave no mint record, and request-level detail has to come from the agent proxy network events. To see the issuances themselves in the Compliance API activity feed at `GET /v1/compliance/activities`, look for the type `ccr_agent_proxy_anthropic_oidc_token_minted`.